The agent helper of Claude Desktop on third-party (3P), the signed binary that runs chats, tasks, and Code sessions, should be allowlisted in endpoint security software by signing identity rather than by path. A rule based on signing identity survives version updates. The path is a poor match target because it includes a `<build-id>` folder, whose 12-character name differs from one build of the helper to the next.